**Q: I have one index that's good for overviews and another for detailed lookups. Can Claude pick the right one per question so my users don't have to?**

Yes. The Claude Cookbook notebook "RouterQuery engine" (published March 1, 2024) demonstrates this in Python with LlamaIndex's `RouterQueryEngine`. You expose each index or query engine as a query engine tool, and the router sends every incoming user query to one of the available tools, with Claude as the LLM.

The tools don't have to cover the same material. They can be different indices or query engines built over one set of documents, or engines built over different documents, which makes the pattern useful for multi-document search. The notebook itself routes between a summary index and a vector index over a single essay.